**Fields of a `tool_use` content block**

A `tool_use` block is how a Claude Messages API response represents one tool call. It has three identifying parts: `id` labels the call, `name` says which tool Claude is calling, and `input` is an object with the arguments. The block is an element of the `content` array in a message with `role` set to `assistant`, and a `text` block frequently sits ahead of it.

```json
{
  "type": "tool_use",
  "id": "toolu_01A09q90qw90lq917835lq9",
  "name": "get_weather",
  "input": { "location": "San Francisco, CA" }
}
```